Dropping the user profile ID and trying again is the wrong reaction when a customer's bucket registration fails with a grant error in Enterprise Frontier Safeguards (EFS) on Claude Platform. A platform that included the customer's user profile ID in the registration and hit this failure should get in touch with its Anthropic account team instead. The error in question is named `grant_required`.